# Code review: a `ResourceTemplate` for a documents folder

A pull request for a Model Context Protocol (MCP) server, written against schema version 2026-07-28, adds this entry to its `resources/templates/list` result. The folder holds Markdown, CSV and PDF files.

```json
{
  "uriTemplate": "file:///docs/{file}",
  "name": "docs_by_file",
  "mimeType": "text/markdown",
  "icons": [
    { "src": "https://example.com/folder.webp", "mimeType": "image/webp" }
  ]
}
```

**Remove `mimeType`.** The field declares the MIME type of all resources matching the template, and it should appear only if they share one type. CSV and PDF files also match this pattern, so `text/markdown` is wrong here.

**Add a `title`.** `name` is meant for programmatic or logical use, and `docs_by_file` suits that purpose. With no `title`, though, `name` is what clients should display. The optional `title` is the field for UI and end-user contexts, and it should be readable by people who don't know the domain terminology.

**Add a `description`.** It is optional, but it explains what the template is for, and clients can use it as a hint that helps the LLM understand the available resources.

**Reconsider the icon format.** A client that renders icons MUST support `image/png` and `image/jpeg` (also `image/jpg`). WebP (`image/webp`) and SVG (`image/svg+xml`, scalable but requiring security precautions) are only at the SHOULD level. A PNG is therefore the more dependable choice.

```json
{
  "uriTemplate": "file:///docs/{file}",
  "name": "docs_by_file",
  "title": "Team Documents",
  "description": "Access files in the team documents folder",
  "icons": [
    {
      "src": "https://example.com/folder-icon.png",
      "mimeType": "image/png",
      "sizes": ["48x48"]
    }
  ]
}
```